**What should I give Anthropic support so they can find one specific failed Claude API call?**

Send the request ID. Each response from the Claude API comes with its own `request-id` header, and the value looks like `req_018EeWyXxfu5pfWkrYcMdjWG`. No two responses share one, so it points to exactly the call you're asking about.

If the call failed and you kept only the error body, you still have the ID. Error response bodies repeat the same identifier in a field named `request_id`. Note the spelling: the header name uses a hyphen, and the body field uses an underscore. Put the ID in your message to support, because it helps them resolve the issue quickly.